A beekeeper has chatted with a hive-journal coach all season, and today's answer from `claude-opus-5` stalls with no token to resume from. The developer wants a clean do-over and suspects that the conversation has grown too long.

In Resumable Messages, a beta enabled with the header `resumption-2026-10-08`, the do-over is called starting again. The app sends the request with no resumption token and leaves out every block that the unfinished turn produced. It also clears that turn's output from the beekeeper's screen.

The length suspicion matters. When the context window is full, the conversation has to be shortened first, and only then does the app start again. For this coach, the order is to trim the history, drop the token and the turn's blocks, wipe the partial answer from the display, and send.